**Q: Once an outside workload swaps its identity token through an Anthropic federation rule, who is it acting as? I'd like to see that in Terraform.**

Look at the rule's `target` block, which says what the rule targets. Anthropic's guidance for the `anthropic_federation_rule` data source in its Terraform provider is to check the target's `type` before reading the other fields. When `type` is `service_account`, tokens minted via the rule act as that service account.

The details are in the nested `target.service_account`, which has two fields. `service_account_id` is the tagged ID of the service account to mint tokens for. `service_account_name` is that account's display name at read time, and it is ignored on writes.